A developer fixes one word in the description of an inventory-lookup tool and deploys. The warehouse assistant, on Claude Sonnet 5.6 through the Claude API, immediately returns 400 errors in conversations that already contain thinking.

A single word is enough to fail the prefix check, which compares `system`, `tools`, and earlier messages with what preceded each returned thinking block when Claude produced it. Messages are just as sensitive. Changing, inserting, moving, or deleting an earlier message counts as a change, regardless of its role. Altering text that comes before a thinking block inside that block's own message counts as well.

The assistant should build `tools` and `system` once per conversation and send that copy every time, so the corrected description reaches only new conversations. It should also return assistant turns exactly as received and put updates in a new message at the end.